The `betas` list on an `anthropic_beta_organization_webhook` resource, which supplies additional values for the `anthropic-beta` header, can be edited without replacing the resource: when only this list changes, the Anthropic Terraform provider updates the resource in place. If the API stops accepting one of the values, the remedy is to correct the list and then run:

```shell
terraform apply -refresh=false
```